Rosa, a platform engineer at an online retailer, is writing an internal note titled "Who can disable our pull request approval rules?" Her draft names GitHub repository admins and the Owners of the company's Claude organization, and she thinks it is complete.

One role is missing. For Claude Approvals, which adds a check to GitHub pull requests reporting who has to approve them under a policy, a Claude Ship admin has two relevant powers. That admin can turn off the organization policy, and can also turn off Claude Approvals itself.

Rosa adds the Claude Ship admins to the note as their own entry, listing both powers. She finishes this review before her team enforces the policy, so the note covers Claude roles as well as the GitHub permissions that govern edits to the policy file.